Your workspace-management job at `platform.claude.com` now runs cleanly on its new secret, yet the replacement isn't complete, because the previous Console Admin API key still exists. Deleting it is the last of the three steps for a Claude Console organization. Don't look on the **API keys** page, which lists the Developer API keys that call Claude. The deletion happens on the Claude Console's **Admin keys** page.